`phone_peering:master` is a Zoom classic OAuth scope described as "View and manage subaccounts' E164 numbers sent via peering API." Five APIs are associated with it in the classic OAuth scopes reference of the Zoom plugin (`partner-built/zoom-plugin` in anthropics/knowledge-work-plugins): List peering phone numbers, Add peering phone numbers, Remove peering phone numbers, Update peering phone numbers and List carrier peering phone numbers.